**Why the read-only list alone can't downgrade a Claude Tag repository**

Listing a writable repository in a Bundle's read-only list isn't enough to reduce its access. The Claude Tag API (beta, for Claude Enterprise organizations only) answers such an update with `400` whenever the write list, `repositories`, is absent:

```text
read_only_repositories: the bundle grants write access to what an entry names; send `repositories` too; `details.repositories` lists each one
```

The downgrade needs `repositories` and `read_only_repositories` in the same request. If the entry was a mistake and writing should continue, drop everything in `error.details.repositories`. The error code to match on is `repository_writable`.